The job-post-builder skill is part of Anthropic's Small Business plugin, published in the GitHub repository anthropics/knowledge-work-plugins. Its reference files include a worked example built around a made-up hire, a Senior Product Manager for a payments team. The example shows the output the skill is expected to produce, a hiring packet of three Word documents: a job post (`Senior-PM-Job-Post.docx`), an interview guide (`Senior-PM-Interview-Guide.docx`) and an offer letter (`Senior-PM-Offer-Letter.docx`).